**`http.fetch` hooks and Claude Code's own requests**

An `http.fetch` hook in a Claude Code mod can receive requests that Claude Code makes itself, such as a model request, in addition to mods' `$.http.fetch` calls. Such a request is marked by this `next.origin` value:

```js
{ plugin: 'engine', tier: 'core' }
```

Events for Claude Code's own requests need Claude Code v2.1.321 or later. In sessions where the built-in guard is loaded, the hook receives them only if the mod counts as your organization's.